**Declaring Slack settings for Claude without writing API calls**

You can describe how Claude should be set up in Slack channels and workspaces, or pull in what is already configured, without coding any requests yourself. Anthropic's Terraform provider does the calling, against the Claude Tag API. That API is in beta under the header `experimental-claude-tag-2026-10-21`, and an organization must be on Claude Enterprise to use it. The resources to look for have names that match `anthropic_beta_claude_tag_*`.